`BASH_DEFAULT_TIMEOUT_MS` and `BASH_MAX_TIMEOUT_MS` are environment variables introduced in Claude Code 0.2.108. That version of Anthropic's terminal coding tool also deprecated the MCP wizard interface in favor of other MCP commands. MCP is the Model Context Protocol, and the wizard was the step-by-step interface for adding MCP servers that version 0.2.32 had introduced.